# Decision guide: someone leaves, or your Claude Enterprise organization needs fewer seats

Two separate things can shrink on a Claude Enterprise plan: the list of members, and the total seat allocation, which is the number of seats the organization pays for. Choose the action by the outcome you want.

**You want to hand a departing person's access to a replacement.** Remove the departing member. Their seat becomes available to assign to someone else, while the total seat allocation and the bill stay the same. Normal team changes like this one (a user joining, leaving or changing roles) are what seat reassignment is meant for.

**You want several active people to take turns on one seat.** Reassignment isn't designed for rotating a seat among active users. Give each additional person a seat of their own.

**You want a lower bill.** Removing members won't achieve it. The total seat allocation has to come down, and the route depends on the kind of plan:

| Plan | How seat reductions work |
|---|---|
| Self-serve Enterprise | Seats can't be removed during the annual term. A lower seat count takes effect only at renewal. |
| Sales-assisted Enterprise | Contact your account manager to discuss changes to the seat allocation. |

**You are on a self-serve plan and can't wait for renewal.** An exception goes through Anthropic's Sales team. Contact them to discuss converting to a sales-assisted plan.